A computer science student working on a class project types "fix the failing test in utils.test.ts" and watches the assistant spend a step fetching the file before it does anything else. He knows exactly which file he means and would like to skip that step.

In Claude Code, he can @-mention the file instead of naming it in plain text. An @-mention attaches the file directly to his message, so the model has its contents from the start.

According to Lydia Hallie's August 14, 2026 article on Claude Code sessions, this saves a Read call, the tool call Claude makes to open a file. It can also save a search, when Claude would otherwise have to go find the file. Since Claude Code resends the conversation after each tool call, skipping a Read also skips the request that would have followed it.